A pending programmatic tool call is a request from Claude's running code that is still waiting for the developer's `tool_result`. On the Claude API, with code execution version `code_execution_20260120` or later, the wait lasts about 4 minutes. After that the call raises a `TimeoutError` inside the code. On supported models such as `claude-opus-5-6`, Claude receives the error in `stderr` and typically retries the call. An example message:

```text
TimeoutError: Calling tool ['query_database'] timed out (no response after 270s).
```